**Additive permissions in Claude Enterprise custom roles**

Custom role permissions in Claude Enterprise are additive. For a member whose role is set to "Custom," a feature granted by any one of their roles is a feature they have, and no role can remove a permission that another role grants. The feature's organization-level toggle must still be on. To give a person permissions in several areas, either create one role that covers those areas or add the person to several groups whose roles cover them.